**Q: We followed the Claude Fable 5.2 migration guide for our Messages API service. Our other workload runs on Claude Managed Agents. Same checklist, I assume?**

No. The Claude Fable 5.2 and Claude Mythos 5.2 migration guide is written for Messages API code. Claude Managed Agents has separate steps for moving an agent to a new model, so follow those for that workload.

Two agent settings need attention during the move. If the agent has an advisor, the advisor's `model` is a second model name to update: set it to `claude-fable-5-2` or `claude-mythos-5-2` when you change the agent's own model. Also look at the agent's `model` object. If it contains `speed: "fast"`, remove that setting as well.